**AWS Management Console credentials for Claude Code on Amazon Bedrock**

AWS Management Console credentials are one of the methods for setting up AWS credentials for Claude Code on Amazon Bedrock. You sign in through your browser with those console credentials and get temporary credentials in return. AWS recommends this method if you access your AWS account as the root user, as an IAM user, or through federation with IAM.